**An error is reported, a termination is obeyed (Claude Managed Agents in Ruby)**

Two events in a Claude Managed Agents (beta) stream sound like endings, but only one should stop a Ruby client from reading. When the session reports a problem, work may remain open, so the client shows the text and keeps listening; that event is `:"session.error"`. When the session has terminated, the client leaves the loop at once; that event is `:"session.status_terminated"`. The error text is read defensively, with a nil-safe call and a fallback word.

```ruby
stream.each do |event|
  case event.type
  in :"session.status_terminated"
    break
  in :"session.error"
    puts "\n[Error: #{event.error&.message || "unknown"}]" # keep streaming
  else
    # ignore other event types
  end
end
```